**Where do authorization errors show up in Claude Platform OAuth? My callback got hit, but there's no code in it.**

Look at the query string of the callback. In Claude Platform OAuth (beta), the authorization server `auth.claude.com` reports a failed authorization by sending the browser to your app's redirect URI with four query parameters: `error`, `error_description`, `state`, and `iss`.

The values of `error` are the standard OAuth 2.0 ones defined in RFC 6749, with one addition that's specific to this platform: `user_profile_already_linked`. If your OAuth library only recognizes RFC 6749 values, add handling for that one. These redirects happen only when the `redirect_uri` you sent matches a URI registered on your app; otherwise the browser isn't redirected at all.